The placeholder `[{"type": "redacted"}]` in an advisor's message does not signal lost advice in Claude Managed Agents (beta). It shows that the advisor, the model the primary thread consults mid-turn, has a redacted policy, as Claude Opus 5.6 (`claude-opus-5-6`) does. The agent reads the complete advice server-side and can act on it. Only the client's view is withheld, and it is withheld on every client surface, so looking elsewhere does not reveal the text.